**Members → Read-only on a fine-grained PAT for the MCP Registry**

Organization permissions → Members → Read-only is the permission a fine-grained GitHub Personal Access Token (PAT) needs for organization publishing on the MCP Registry, currently in preview. It is the fine-grained equivalent of the classic `read:org` scope. A token lacking it gets only your personal namespace. Each fine-grained PAT is scoped to a single resource owner, so create it for the organization you intend to publish to.